Every time Kenji asks Claude Code to rebuild his team's search index, Claude gets an error instead of a result:

```plaintext
MCP server "search" tool "rebuild_index" sent no response or progress for 300s; aborting.
```

He has hit Claude Code's idle timeout, its built-in time limit for MCP tools. Claude Code starts a timer when Claude calls a tool, and ends the call if the tool goes too long without sending either a result or a progress update, which is a short message saying how far along it is. By default the limit is five minutes (300 seconds) for a server at a URL over HTTP, and 30 minutes for one on the user's own computer over stdio.

Kenji's server is at a URL, and his tool stays silent during the rebuild. It needs to send progress updates until its work is done.